A science communicator named Tobias publishes long videos, short clips, photos and written threads, each on a different network. Before adopting any tool, he asks one question: does it cover every place where his audience follows him?

The Postiz plugin for Claude Code, a social media automation tool by Nevo David, works across 28+ platforms. Its claude.com marketplace listing names seven of them: X, LinkedIn, Reddit, YouTube, TikTok, Instagram and Facebook, followed by "and more". Tobias uses YouTube, TikTok, Instagram and Reddit, so all four of his networks appear among those named.

To check which of his accounts are connected, he can set the `POSTIZ_API_KEY` environment variable and ask in Claude Code, "List all my connected social media integrations". From there, Postiz can schedule posts, upload media and track analytics across supported platforms.